Claude Cowork takes the agentic capability that Claude Code gave developers in the command line and brings it to the desktop. Anthropic, writing in April 2026, described it as intended for everyone else at a company. The roles Anthropic named include analysts, lawyers, account executives and marketers, a list it left open with "and more."